Pro and Max subscribers who already had Claude projects were told on September 17, 2026 that those would go on working as before, with an upgrade to follow once the rollout reached chat and Cowork. Team and Enterprise plans, and availability across all of Claude, were placed later in the schedule, after a coming week in which more Claude Code users on Pro and Max would gain access. This was Anthropic's stated rollout plan for redesigned Claude projects.